**No `session.status_idle` for ages. Is my stream broken?** *The agent kicked off a dynamic workflow over a few hundred files in Claude Managed Agents (beta), and the session just says `running`.*

That silence is expected. While a workflow run is running, the session stays `running` and emits no `session.status_idle`. The one exception is an idle with stop reason `requires_action`, which arrives when no thread is working and one is waiting on your client.

Paused runs behave differently. A paused run doesn't keep the session `running`, so the session can go idle with that run still open. If your client has an idle break gate (a check that leaves the event loop on idle), it can fire at that point. Track runs from `workflow_run.created` to `workflow_run.status_ended` and confirm that none is open before leaving.